**Q: I set `api.wif.workspaceId` for our MCP tunnel Helm install since the tunnel isn't in the default workspace. Done?**

That's half of it. A tunnel outside the organization's default workspace needs two steps. The other one is adding the federation rule's service account to that workspace, because the Tunnels API authorizes requests against the service account's workspace memberships.

With membership in place, your `values.yaml` carries the workspace ID next to the other Workload Identity Federation keys:

```yaml
api:
  wif:
    federationRuleId: "fdrl_..."
    organizationId: "00000000-0000-0000-0000-000000000000"
    workspaceId: "wrkspc_..."
```

This applies to programmatic-access installs of the Anthropic chart. MCP tunnels on Claude Platform are in research preview, and you request access to use them.